**Can I just type what I want to the Sourcegraph plugin in Claude Code, or is it slash commands only?**

Plain-language prompts work alongside the slash commands `/sourcegraph:sg-search` and `/sourcegraph:sg-file`. The plugin's marketplace listing offers three prompts to try. One checks which repositories still rely on a deprecated function, another looks through commit history for database migration changes, and the last follows a type from its definition to its references:

```
Search for all uses of the deprecated handleAuth function and show me which repos still depend on it.

Find recent commits that modified database migration files across all backend repos.

Trace where the UserSession type is defined and list every file that references it.
```